**Checklist: before you enable Resumable Messages on existing code**

Resumable Messages is a beta feature of the Claude Messages API in which one turn can span several requests. Code that was written without it makes assumptions about `stop_reason` and `stop_details` that need a second look.

- [ ] **Find null checks on `stop_details`.** Without the beta, this field is `null` unless the stop reason is `refusal`, in which case it identifies the policy category. With the beta, it is present on every response and its `type` repeats `stop_reason`. A test such as `if response.stop_details is not None` stops being a refusal detector. Replace it with `response.stop_reason == "refusal"`.

- [ ] **Add a `server_timeout` case.** Requests that don't enable the beta never receive this value, so older handlers lack it. It means that the API ended the request at or before its server timeout. Only complete blocks are in `content`, so the response counts as truncated and shouldn't be treated as the finished answer.

- [ ] **Branch on the resumption type.** After `server_timeout`, read the `type` of `stop_details.resumption`. The value `available` means that the same object holds a token, and you resume the turn with it. Every other type is the case in which the response has no token, which needs its own path.

- [ ] **Rewrite the `pause_turn` continuation.** A paused server-tool turn is continued with its resumption token once the beta is on. A continuation that enables the beta and omits the token can return a 400 error.

- [ ] **Review the other handlers.** The Resumable Messages procedures also replace the usual steps for `max_tokens`, `tool_use`, `refusal` and `model_context_window_exceeded`.